The math reference of the `k12-lesson-differentiation` skill, part of the anthropics/k12-teacher-skills repository, lists three "Defaults applied silently" under rule R8. The tiers are below, at and above. The UDL features, which the file defines here as sentence stems and a vocabulary glossary, go into all three student worksheets rather than only the Below worksheet, a requirement it ties to rubric item O5. The scope is the full lesson, including the exit ticket.